`ZoomSDKVideoRenderMode` is the enum that selects the rendering backend of the Zoom Meeting SDK for Windows, set through `InitParam.renderOpts.videoRenderMode`:

```cpp
enum ZoomSDKVideoRenderMode {
    ZoomSDKVideoRenderMode_None = 0,       // Auto (default)
    ZoomSDKVideoRenderMode_Auto,
    ZoomSDKVideoRenderMode_D3D11EnableFLIP, // D3D11 with DXGI flip model (best)
    ZoomSDKVideoRenderMode_D3D11,           // D3D11 standard
    ZoomSDKVideoRenderMode_D3D9,            // D3D9 fallback
    ZoomSDKVideoRenderMode_GDI,             // GDI software fallback (VMs)
};
```

The default, `ZoomSDKVideoRenderMode_None`, has the value 0 and means auto. The Zoom plugin for Claude marks D3D11 with the DXGI flip model as the best option, D3D9 as a fallback, and GDI as the software fallback for VMs.